Stopwatch timings are how a developer has been guessing whether her screenplay-feedback tool really reuses the script between notes, and the numbers are too noisy to trust.

The Claude Messages API reports prompt caching activity directly in each response's usage data. Two fields show how well a caching strategy works:

- `cache_creation_input_tokens`: new tokens being written to the cache at cache breakpoints, the points marked with `cache_control`.
- `cache_read_input_tokens`: tokens retrieved from the cache.

With the Python SDK, she can print them after any `client.messages.create` call:

```python
print(response.usage.model_dump_json())
```

A first request that stores the script shows its tokens under `cache_creation_input_tokens` and 0 under `cache_read_input_tokens`. When a follow-up reuses the entry, the script's tokens appear under `cache_read_input_tokens`. Reads that stay at 0 mean the requests are getting no cache hits.